**Bank transfer for our Claude API invoice went through in full two days ago. Status hasn't changed. Do I have to tell someone to mark it paid?**

You don't. Once the full amount of a Claude API invoice paid by bank transfer is received, the invoice is marked paid automatically. Processing can take around five business days, so an unchanged status after two days is within the normal window. The condition to verify is that the full amount really arrived: a bank transfer must match the invoice amount exactly, and one that falls short by even a few cents isn't applied, leaving the invoice past due until the rest comes in.